**Which models and products let Claude work while a tool runs**

Claude Opus 4.8 and newer models can continue working while an app finishes running a tool and sends its result later. Where a developer builds determines the release stage: on Claude Managed Agents the capability is a public beta, while on the Messages API it has general availability. Two exclusions apply. It isn't offered in batch requests, and it isn't available to some organizations and platforms. Anthropic's name for the feature is async tools.